Confidence calibration, as Anthropic's case study on cubic describes it, is the match between how confident Claude says it is and how often it is right. The code review platform cubic chose Claude Sonnet 4 partly for this. According to the case study, when Claude reports being 80% confident about something, it is typically correct about 80% of the time, which makes its confidence levels reliable indicators for teams.